At month end, a bookkeeper named Ingrid drafts her entries by copying last month's and changing the amounts. Her reviewer keeps sending them back, either because a debit and credit need correcting or because the backup is missing.

The `/journal-entry` skill in the Finance plugin for Claude Cowork addresses this. It prepares journal entries with proper debits, credits and supporting documentation for month-end close. It is one of eight close-week skills in the plugin, which come structured to read source documents and produce a structured accounting record. Ingrid adds the Finance plugin and opens `/journal-entry` in Claude. If her admin manages plugins, Finance may not be available to her yet. The skill is a starting point: when her firm's practices differ, she can ask Claude to edit `/journal-entry` with her feedback, and it runs with her standards from then on.